**What a seat tier change does in Claude for Government**

A seat tier change in Claude for Government takes effect on the user's very next request. If the new tier has a different set of allowed models, any model missing from that set becomes unavailable to the user immediately. The move leaves the user's usage counters untouched, and on that next request they are measured against the limit of the new tier.